**Customer-owned resources on Claude Platform: four cases**

Several Claude Platform features depend on something that a customer owns and Anthropic does not. Four releases from November 2026 show the pattern.

*Infrastructure.* Self-hosted Claude Managed Agents arrived on November 12, 2026. Going beyond self-hosted sandboxes, it had the customer run the entire Managed Agents service and hold the agents, sessions, and session history on its own infrastructure. Model requests went from the server to a provider that the customer selected, and Anthropic was the default. Interested customers contacted their Anthropic account team for access.

*Email domains.* From November 13, 2026, a verified domain decided what the Compliance API Activity Feed logged about a member's account. Activities such as sign-outs, account deletions, and sign-ins by email link or social login were recorded only if the parent organization had verified the domain of the member's address. Verifying more domains covered more members, with the caution that verification can affect SSO.

*Encryption keys.* A customer-managed encryption key depends on the customer's key management service. On November 16, 2026, organization webhooks, which were in beta, gained two event types for this dependency: `external_key.failed` for a service that keeps refusing the key, and `external_key.recovered` for a key that works again.

*A paying organization.* Linked billing, a beta from November 17, 2026 that used the `user-profiles-billing-2026-10-01` beta header, let an app's customer pay for the app's Claude usage through its own Claude organization. Once the organization was linked, the developer chose the payer with `billing_policy` on each `/v1/messages` or `/v1/chat/completions` request. It worked for organizations that pay Anthropic directly for API usage.